`fine-grained-tool-streaming-2025-05-14` is the beta header that turned on fine-grained tool streaming when the feature launched in beta on the Claude API on June 11, 2025. The date inside the header string is earlier than the launch date, so the value has to be copied exactly:

```
fine-grained-tool-streaming-2025-05-14
```

With the feature enabled, Claude could stream tool use parameters, meaning the values it supplies for a tool call, without buffering them and without JSON validation.